**The MCP server advertises Events. What are the steps from there to an actual subscription?**

For MCP Events (`io.modelcontextprotocol/events`, a Beta extension), the client does three things:

1. Call `events/list` to discover the event types that the server offers.
2. Validate your subscription arguments against the `inputSchema` of the event type you want. Arguments are what narrow a stream, for example to P1 incidents for one service.
3. Choose a delivery mode from that event type's `delivery` list.

Don't assume your favorite mode is available. Poll (`events/poll`), push (`events/stream`) and webhook (`events/subscribe`) are all optional, and each event type lists a non-empty subset of them.